Before approving a pilot, a university IT director wants to know what Anthropic itself does to stop malicious web pages from steering Claude when it operates a browser or desktop.

Anthropic's May 2026 article "Best practices for computer and browser use with Claude" describes a defense against prompt injection, meaning adversarial instructions embedded in content the agent encounters, with three layers. Training-time robustness builds resistance into the model. Real-time classifiers scan content entering the context window and flag potential attacks. In continuous red teaming, Anthropic's security researchers keep probing these defenses, and Anthropic takes part in external adversarial evaluations to benchmark robustness against evolving attack techniques.

Anthropic said it had continued to invest heavily in all three layers since its initial computer use research preview. It added that each new model generation incorporates stronger training-time defenses and more capable classifiers.